**"Who can fix the problem?" for MCP error messages**

The question "who can fix the problem?" guides the next step written into an MCP tool's error message. It has three common answers, shown here for a room-booking MCP server. If Claude can fix it, give the correction: `Use a 24-hour clock, such as 14 for 2 p.m.` If the person using Claude has to decide, direct Claude to them: `The office is closed on January 1. Ask the staff member to choose another day.` If neither can fix it, as when the booking API is down, say so: `Tell the staff member to try again later.`